**Q: How does Daily brief decide that its post went out, and when does it update its records?**

The Daily brief quickstart in anthropics/claude-quickstarts spells out the order in `agents/daily-brief/agent.md`. Before posting, the agent is told to look for today's edition. It then posts and reads Slack's response body, checking for `"ok": true` and a `ts`, before it counts the brief as posted. Only after that confirmation does it change its state. It moves the bookmarks, which mark where each source was last read, adds lines to the ledger of items already reported, and writes the run record to `runs/<date>.md`.